# Decision guide: provisioning links for Claude Code agent proxy credentials

**A teammate must add a credential to an agent proxy profile but is not an owner.** Use a provisioning link. An organization owner generates this single-use link for a target profile, and the teammate submits the credential through it without being given the owner role. The Compliance API feed (`GET /v1/compliance/activities`) notes the event as `ccr_agent_proxy_provisioning_link_generated`, where `link_id` identifies the link and `profile_id`, shaped like `capp_01HX...`, is the profile that will receive the credential.

**You are deciding how to handle `link_id` in reports.** Treat it as a correlation value for matching up activities. It is not a bearer credential: redemption needs an org-member session.

**The link went out and nobody has filled it.** If it is no longer wanted, an owner can revoke it. The matching activity, `ccr_agent_proxy_provisioning_link_revoked`, concerns unfilled links and reports the `link_id` together with the `profile_id` of the profile that was targeted.

**A credential has arrived and you want to know what it is.** Read `ccr_agent_proxy_provisioning_link_submitted`. A trimmed example:

```json
{
  "type": "ccr_agent_proxy_provisioning_link_submitted",
  "credential_id": "apc_01HX...",
  "credential_type": "bearer",
  "link_id": "...",
  "profile_id": "capp_01HX...",
  "host_constraint": ["api.example.com"]
}
```

`credential_type` states the kind of credential, with `"bearer"` and `"basic"` as examples. `host_constraint` holds the host name patterns that the credential may be sent to, and because it is optional it can be absent.

| Question | Activity type |
|---|---|
| Was a link created, and for which profile? | `ccr_agent_proxy_provisioning_link_generated` |
| What was submitted through it? | `ccr_agent_proxy_provisioning_link_submitted` |
| Was it withdrawn while still unfilled? | `ccr_agent_proxy_provisioning_link_revoked` |